**Who can join the MCP Authorization Interest Group**

The Authorization Interest Group (Auth IG) of the Model Context Protocol (MCP) is open to anyone. Joining its Discord channel, attending its calls and contributing all work without formal membership and without an approval step. The group is especially looking for three kinds of participants: vendors of identity providers (IdPs), implementers of MCP clients and servers who ship authorization support, and operators who integrate MCP with enterprise IdPs.